The finance lead of an architecture practice comes back from leave to a queue of colleagues' asks awaiting a yes or no. One of those colleagues, meanwhile, needs to ask for a card and for a batch of transfers.

Both sides of this are covered by Qonto MCP, the connection from the Qonto plugin in the Claude marketplace that brings a Qonto business account into Claude. Its tools for requests include two for deciding, `approve_request` and `decline_request`, and two for asking, `create_card_request` and `create_multi_transfer_request`.

Once Qonto MCP is connected, Claude can handle team expense requests. The listing says that every action runs with the access the user already has in the Qonto app, and this holds for the finance lead and the colleague alike.